Lena, an integrations specialist at a nonprofit food bank, lists several servers for a stored login in a Claude API request. The request is refused as a conflict, even though she is sure no other login has exactly the same settings.

Her error is `credential_host_in_use`, returned with HTTP status 409. The Claude API beta reference defines it as `allowed_hosts` covering a host that a read-only credential of the Bundle also covers, the Bundle being the object that holds the credentials. The conflict is a shared host with a read-only credential. Identical `allowed_hosts` and `path_prefixes` are reported by another code, `credential_already_exists`.

To find the credential she overlaps with, Lena checks `details`, a `BetaCredentialHostInUseErrorDetails` object. It contains `error_code: "credential_host_in_use"` and a `credential_id` string, that credential's identifier, which starts with `apc_`.